Ingrid maintains her team's Claude Code setup. Before rolling out a Salesforce plugin, she wants to know at which moments in a session it runs something of its own.

Those moments are set by hooks, each of which runs when a particular event occurs. The Salesforce Development plugin includes hooks for six events, according to its Claude marketplace listing:

- `PreToolUse` runs before a tool call.
- `PostToolUse` runs after a tool call.
- `PostToolUseFailure` runs after a tool call fails.
- `SessionStart` runs when a session starts.
- `SessionEnd` runs when a session ends.
- `Stop` runs when Claude finishes responding.

Three of the six surround tool calls, two mark the start and end of a session, and one follows the end of a response. Ingrid adds these six event names to her rollout notes for Salesforce Development.